A ski resort's app answers "is lift 4 open?" by having Claude call a lift-status tool. Skiers standing in the cold notice the pause before the lookup even starts, and testing at `low` effort didn't remove it. The developer wants to know what changes in the response if Claude stops reasoning first.

With thinking turned off on the Messages API, Claude starts its answer or its first tool call right away, and the response has no reasoning blocks. On Claude Haiku 5.5, the developer sends `thinking={"type": "disabled"}`, accepted at `high` effort or lower, and gets back only text and tool calls.

Effort doesn't become irrelevant: it still applies to the text and the tool calls. One risk needs testing, because with no thinking Claude Haiku 5.5 can skip a tool call that it needs or write one as plain text.